Brides and grooms using a speech-writing app stare at one spinner for the whole job. The developer wants separate labels for "writing your toast" and "checking it against your requirements", and has been guessing the phase with timers.

The event stream of Claude Managed Agents (beta, header `managed-agents-2026-04-01`) already distinguishes them. When a session has an outcome, meaning a target result that a grader evaluates against a rubric, the grader's work is reported by three events:

- `span.outcome_evaluation_start`: the grader begins evaluating one iteration loop.
- `span.outcome_evaluation_ongoing`: a heartbeat while the grader runs.
- `span.outcome_evaluation_end`: the evaluation cycle has ended.

The agent's own progress, such as messages and tool use, arrives as `agent.*` events on the same stream. Map those to "writing" and the span events to "checking". Only outcome-oriented sessions emit the three span events.